# Reading Claude Code marketplace name messages by version

Several Claude Code checks and messages about plugin marketplace names depend on the installed version, so two people can see different output for the same marketplace.

| Minimum version | Where it appears | Message or behavior |
| :- | :- | :- |
| v2.1.282 | `claude plugin list`, `/plugin` | `Claude Code refuses the marketplace name "<name>"` |
| v2.1.290 | `claude plugin marketplace add` | `Can't use the marketplace name "acme-x-tools"` |
| v2.1.292 | The refusal message | Lists the rename steps for an inline declaration |
| v2.1.296 | `claude plugin marketplace add` | `Claude Code reserves this name and cannot register a marketplace under it` |

**v2.1.282.** A registered marketplace whose name imitates an official one has stopped loading, and the message says to remove it. Doing so uninstalls its plugins and, where possible, deletes their data, options, and secrets.

**v2.1.290.** A marketplace from the `github` source `acme/x-tools` downloads through the folder `acme-x-tools`, following the pattern `<owner>-<repo>`, whatever its own `name` is. While it is registered under another name, a different marketplace called `acme-x-tools` is downloaded and then refused.

**v2.1.292.** For a refused marketplace that a settings file declares inline, the instruction is to rename the entry before removing the old name.

**v2.1.296.** The name equals a member of every JavaScript object: `constructor`, `hasOwnProperty`, `isPrototypeOf`, `propertyIsEnumerable`, `toLocaleString`, `toString`, or `valueOf`.

One related message concerns characters. A name with a control or bidirectional-formatting character reports `Marketplace name cannot contain control or bidirectional-formatting characters` alongside the impersonation error, `Marketplace name impersonates an official Anthropic/Claude marketplace`.